The Team Chat OAuth setup example is a file in the partner-built Zoom plugin of the anthropics/knowledge-work-plugins GitHub repository, at `partner-built/zoom-plugin/skills/team-chat/examples/oauth-setup.md`. Its title is "OAuth Setup (Team Chat API)", and it explains how to set up OAuth authorization for the Zoom Team Chat API. The file characterizes that API as the one for user-level actions. The surrounding Zoom plugin is a Claude plugin for planning, building and debugging Zoom integrations.